Five figures in the Clinical Trial Forecast skill's `sim_finalize` prompt (anthropics/life-sciences) examine PTS, the probability of success. `epistemic_decomposition.png` is a heatmap of PTS by quintile of the true effect × quintile of the control rate, the "weak drug" vs "unlucky trial" separation. `pos_sensitivity_curve.png` plots conditional probability of success against the true effect on the primary endpoint. `tornado.png` shows PTS at each key parameter's 10th/90th percentile, sorted by swing. `pts_vs_n.png` plots PTS against a sample-size multiplier. `endpoint_binding.png` gives each endpoint's success probability and probability of being the binding constraint.